**Why a Claude Platform tunnel token does not describe a Claude Enterprise tunnel**

A team that works with both Claude Platform and Claude Enterprise deals with two credential setups for MCP tunnels. The federated access token and required headers of the `/v1/tunnels` API belong to Claude Platform, while an Enterprise tunnel comes with tunnel credentials of its own. Before any Claude Platform work begins, the team also has to submit the access form at https://claude.com/form/mcp-tunnels, because the feature's status there is research preview.